A patient advocate reading a draft protocol thinks about a volunteer who wears a nicotine patch, runs every morning and lives with a relative whose immune system may be weak. What might the trial ask of him? The customizable example text in Section 5.3 Lifestyle Considerations of the NIH-FDA Phase 2/3 clinical trial protocol template, included in the clinical-trial-protocol skill of Anthropic's anthropics/healthcare repository, touches all three. Participants who use tobacco are instructed that nicotine-containing products, including nicotine patches, are not permitted while they are in the clinical unit. They abstain from strenuous exercise for a number of hours, to be specified, before each blood collection for clinical laboratory tests, though light recreational activities such as watching television or reading are allowed. They are also asked to minimize interactions with household contacts who may be immunocompromised.